The builder brief exercise in Claude Academy's "AI Fluency for builders" course does not end with the first draft. Once Claude or another AI assistant has drafted the brief, a reusable context document for future AI sessions, the builder reviews it together with the assistant and adds anything missing. The builder also requests a format that is easy to copy and reuse. The result is the brief used for the rest of the course.